**I thought blocking crawlers only helped with images and video for Claude web search. Can I just block Anthropic's own bots instead, and does that cover text pages?**

Those are two different options. Blocking media files with robots.txt rules is aimed at the bots of Anthropic's search partners, and it applies to images and video. Disallowing Anthropic's bots is a separate way for a site owner to block or remove a website from Claude web search, and it applies to all content types, text pages included. Anthropic has its own set of instructions for disallowing its bots, which a site owner follows to set this up.